`inferenceIdpOidc`, the Claude Code key for company-account sign-in to an LLM gateway (v2.1.347 or later), has Managed scope, meaning it belongs in the settings an organization deploys. Claude Code reads it only from a source on the machine: `managed-settings.json`, the macOS plist, or the Windows HKLM registry. The key has no effect when it appears in a per-user registry policy, in server-managed settings, or in the output of a policy helper.